Auto mode's messages about blocked calls were improved in Claude Code 2.1.314, released October 30, 2026. After the change, a message named the command that was blocked. It said that Claude may retry and that auto mode checks the call again. It also pointed the user to `/permissions` as the place to review the block.